**Q: If I make a poster or report with an OFL font, does my document have to be released under the OFL as well?**

No. Condition 5 of the SIL Open Font License (OFL) 1.1, reproduced in THIRD_PARTY_NOTICES.md of the anthropics/skills repository, states that the requirement to remain under the license does not apply to any document created using the Font Software. The requirement binds the Font Software itself, which is the set of files released under the license. Those files, modified or unmodified, in part or in whole, must be distributed entirely under the OFL and must not be distributed under any other license.